**Glossary of terms for building with Agent Skills**

**Agent Skill.** A modular package of instructions, metadata and optional resources, such as scripts and templates, that extends what Claude can do.

**`SKILL.md`.** The one file that every Agent Skill must have. It opens with YAML frontmatter and continues in Markdown.

**Frontmatter.** The YAML block between two `---` lines at the top of `SKILL.md`. It has two required fields, `name` and `description`, and a Skill that lacks either one is invalid.

**`description`.** The field that states what the Skill does and also when Claude should use it. It cannot be empty, cannot exceed 1,024 characters and cannot contain XML tags.

**Body.** The Markdown after the closing `---`. The template starts it with the heading `# Your Skill Name`. Next comes `## Instructions`, with clear, step-by-step guidance for Claude to follow, and then `## Examples`, with concrete examples of the Skill in use.

**Claude API skill.** An open-source Skill from Anthropic that supplies Claude with up-to-date API reference material, SDK documentation and best practices for eight programming languages. It comes bundled with Claude Code, and it can be installed from the skills repository at https://github.com/anthropics/skills.

**Skill content scanning.** An option that Claude Enterprise organizations can turn on for custom Skills uploaded in claude.ai and Claude Cowork. Uploads made through the Skills API (the `/v1/skills` endpoints) or the Claude Console are not scanned.

**ZDR.** Zero data retention. ZDR arrangements do not cover Agent Skills, so Anthropic's standard data retention policy governs both Skill definitions and the data from Skill execution.